A team that does its work in Slack and wants Claude present there as a participant, instead of in a separate one-person chat, is looking for Claude Tag. The name refers to Claude joining the team's Slack workspace as a member. Colleagues then bring it into a conversation by tagging it in a channel where it has been added.